**One shared client, many chats: labelling each call's trace**

*Hey all! My PHP chat app reuses one Anthropic client for every user's chat. I'd love each Claude call to be tagged in OpenTelemetry with the chat it belongs to. Surely I don't need a new client per chat?*

You can keep the shared client. The Anthropic PHP SDK accepts an OpenTelemetry conversation ID on an individual call, through that call's `requestOptions` argument. Nest it under `openTelemetry` and then `conversationId`:

```php
$message = $client->messages->create(
    maxTokens: 1024,
    messages: [['role' => 'user', 'content' => 'Hello, Claude']],
    model: 'claude-opus-5-6',
    requestOptions: ['openTelemetry' => ['conversationId' => 'conv_42']],
);
```

Replace `'conv_42'` with the identifier of the chat being served. Since request options belong to one call, supply the ID on each `messages->create` call that should carry it.